# Troubleshooting Git and GitHub MCP Servers in the Claude Agent SDK

These entries cover setup problems when connecting the Git or GitHub Model Context Protocol (MCP) server to a Python agent, as in the Claude Cookbook observability agent example.

## The Git server was given the wrong directory

`mcp_server_git` must be pointed at a valid Git repository path. Code that passes `os.getcwd()` may be handing it a subdirectory, since the working directory is not always the top of the repository. Have Git report the root and use that value for `--repository`:

```python
git_repo_root = subprocess.run(
    [shutil.which("git"), "rev-parse", "--show-toplevel"],
    capture_output=True,
    text=True,
    check=True,
).stdout.strip()
```

## Docker is missing or stopped

The GitHub MCP server depends on Docker because it runs in a containerized environment, which provides security and isolation. Install Docker Desktop, make sure it is running (its icon shows in the system tray), and type `docker --version` in a terminal to verify. When Docker will not start at all, check the BIOS and confirm that virtualization is enabled.

## No GitHub token is configured

The GitHub example expects a Personal Access Token in the `.env` file, under this exact name:

```
GITHUB_TOKEN="<token>"
```

If you are unsure which kind to create for the demo, choose a "Fine-grained" token and keep the defaults, which are public repos and no account permissions.

## A tool list still says "Task"

The subagent tool went by "Task" in releases of claude-agent-sdk earlier than 0.2 and is now named "Agent". Check which version is installed, and on 0.2 or later write `"Agent"` in lists such as `disallowed_tools`.